A bakery chain's lone developer, Hana, already has a Python script that sends questions to Claude through the Messages API. Now the owner wants Claude to work out sales figures by running real calculations, and Hana has blocked out two days for what she assumes is a large integration.

Turning on code execution takes one entry in the request's tools list. The tool lets Claude write Python, run it in a container on Anthropic's side, and answer from the output. Hana can keep the list in a constant:

```python
TOOLS = [{"type": "code_execution_20260120", "name": "code_execution"}]
```

Her request then passes it as `tools=TOOLS`. The entry has two fields: `type`, whose trailing date is the tool's version, and `name`, set to `code_execution`. Any sales files still on her machine have to be uploaded with the Files API and referenced in `container_upload` blocks.